Hana, a translator on Linux, has the desktop app open automatically when she logs in. Some mornings it complains about her key, so she digs the key out of her notes and pastes it in again.

She can skip the pasting. Claude Desktop on third-party (3P) decrypts a saved API key through the operating system's secure storage, and on Linux the app can start at login before the keyring does. When secure storage isn't available at launch, the banner **Claude can’t read your saved key** appears, and restarting the app once secure storage is available is enough.

A Mac has a related case: the app can't access the keychain as it launches, for example because the user dismissed the keychain prompt. The user restarts the app and enters their password or clicks **Allow** if macOS asks. Entering the key again is for when the banner stays.